Knowing what an organization's AI use policy permits staff to put into Claude is one of four takeaways Anthropic lists for a session aimed at nonprofit staff. Attendees are also said to come away with a brief note for the person who manages their account, a piece to send within the week, and something to repeat the following week so that it sticks. These takeaways belong to the webinar "Claude for Nonprofits: A Staff Guide to Making Claude Useful on Day One".